**A fixed manual followed by a changing question**

Many Claude Messages API requests repeat the same long text, such as a product manual, and then append something new each time, such as the current time or the user's question. To get cache reads, the repeated text has to end at the marked block, because prompt caching writes only there. Marking the new part instead produces a fresh entry on every call and no hits. The marker is the `cache_control` breakpoint, and a single one on the last unchanging block usually does the job.